To run agent sessions in cloud sandboxes on Claude Platform, a developer defines an environment with `type: cloud` and passes its ID when starting each session. The API behind this, Claude Managed Agents, is still in beta, which means it comes with a required beta header. For cloud environments the value to supply is `managed-agents-2026-04-01`.